**Why the five deletion steps run in this order**

Deleting the user profile of an Enterprise Frontier Safeguards (EFS) customer on Claude Platform takes five steps when the profile has a linked workspace. Step 3, archiving, is permanent, and the two steps before it handle work that may be impossible later.

| Step | Action | Reason for its position |
|---|---|---|
| 1 | Stop all requests that carry the user profile ID. Have the customer respond to open Safety Cases, and wait until the cases close. | Archiving halts requests, but not always immediately. It also detaches the bucket, after which Anthropic might not read a response. |
| 2 | Download the files and results you need, and delete those you must erase. | An archived workspace keeps its files and message batch results, and you can no longer download or delete them. |
| 3 | Archive each linked workspace, following the steps for an attached user profile. | The API won't delete the profile while a linked workspace is unarchived. |
| 4 | Wait 3 hours if a bucket was attached. | The API refuses the delete until then. |
| 5 | Send the delete request. | Its preconditions are now met. |

Swapping steps 2 and 3 shows what the order protects. A team that archives first, expecting the workspace's contents to vanish, ends up with files that still exist and that it can't remove.

One obligation outlasts step 5. The customer keeps the bucket, any key, and Anthropic's access to both. If they plan to withdraw that access, the platform speaks to its Anthropic account team beforehand.